Work in a Slack channel doesn't always begin with someone typing `@Claude`. Claude Tag can start a task on a schedule, and it reaches exactly what the channel grants, no differently than if a person had asked. A scheduled task of this kind is a routine. Routines sit alongside two other forms of long-running work: following a pull request to act on its changes, and continuing over many turns in a single thread.